Text sitting in a calculation that needs a number is a data type problem, and in a discounted cash flow (DCF) spreadsheet model it shows up as a #VALUE! error. Clearing it means checking that every input is formatted as a number. Both the cause and the fix are set out in TROUBLESHOOTING.md, the troubleshooting guide of the dcf-model skill in the model-builder plugin of Anthropic's anthropics/financial-services repository.